# Worked example: a variance skill goes through Claude's skill flywheel

A company runs Claude under the "Guided creation" governance posture. In Organization settings > Plugins & skills (Policy tab), Skills, User-created skills and Skill sharing are On, and Publishing is Off. Users can therefore create personal skills (instructions that tell Claude how to do a task) and share skills and their own plugins with peers, but they cannot share peer-to-org. Champions review skills and promote the best ones to team plugins.

A champion is an enthusiastic adopter who joins the pilot if there is one, tests workflows, demos at workshops, maintains plugins and drives adoption in a department. Champions and power users do the building for their teams; admins and rollout leaders concentrate on strategy, champion selection and enablement.

1. **Build.** A financial planning and analysis (FP&A) manager writes a skill that pulls monthly variance reports, with instructions on how to analyze revenue, and shares it with teammates.
2. **Vet.** A few FP&A analysts test and screen the skill to make sure that it is effective and safe.
3. **Promote.** The finance champion adds the vetted skill to the Finance team plugin. A plugin is an installable package of skills plus connectors that goes to specific teams or to the whole organization, so every finance teammate now receives the skill. When it runs, a connector supplies the data, the skill directs Claude, and the plugin has delivered both. Any FP&A analyst can run it or schedule a prompt that runs it on a cadence.
4. **Spread.** Accounting builds skills for journal entries, and Treasury builds them for daily cash management. A department champion or admin screens and approves each one, and the department works toward a mature library of vetted skills.